**Can I configure both AppRole and a token file so my self-hosted Claude Managed Agents server has a backup way into HashiCorp Vault?**

No. With `secret_store.type: hashicorp_vault`, set exactly one login method out of `token_file`, `kubernetes` and `approle`.

If you choose the token file, `secret_store.token_file` (`CMA_SECRET_STORE__TOKEN_FILE`) holds the path of a file containing a Vault token. Keeping that token current is the job of another process, for example Vault Agent. The setting has no default. This block for the server's YAML settings file uses placeholder values:

```yaml
secret_store:
  type: hashicorp_vault
  prefix: cma/
  address: https://vault.example.com
  token_file: /etc/cma/vault-token
```